# Briefing: product-in-hand ads with Seedance 2.0 R2V

**Model.** For a spoken ad in which someone holds a product, the QuickDesign skill (quickdesign plugin, anthropics/claude-plugins-community) has Claude use Seedance 2.0 Reference-to-Video, slug `seedance-2.0-r2v`. It is the primary `video_generate` model, served by fal or kie, and the default for every spoken-script video, single- or multi-segment. Claude leaves it only if the user explicitly asks for another model ("use Kling", "use Sora 2") or if the registry no longer lists it.

**Inputs.** The QuickDesign CLI's `--reference-image <url|path>` flag is repeatable, and order determines the label: the first image is `@Image1`, the next `@Image2`. Audio references (at most three) and video references follow the same pattern as `@Audio1` and `@Video1`.

**Who carries what.** `@Image1` supplies the person's identity, wardrobe, setting and lighting. `@Image2` and `@Image3` supply product detail such as stitching, labels and engravings, which should never be described in prose. The segment's action and quoted dialogue go in words, while a framing change goes in words or in a per-segment edited reference.

**Prompt.** The skill's usual skeleton, which opens with `@Image1 in the same exact setting throughout.`, expands for multi-product UGC to this:

```
@Image1 in the same setting. The held product matches @Image2 / @Image3 exactly.
<action>. He/She says: "<script>".
No music score. No subtitles or on-screen text.
Vertical 9:16 format.
```

**Risk.** Seedance 2.0 R2V can drop fine print during motion, including brand wordmarks, hallmarks like "925", model numbers and care labels. Where label fidelity matters, the skill prescribes three steps: confirm first that the source banana edit or first-frame reference shows the text legibly, mention that specific text by name in the prompt, and check the rendered first and last frames.